**`availableModelsMatch` and hook regions on Amazon Bedrock**

`availableModelsMatch` set to `"exact"` began limiting the regions that hooks use on Amazon Bedrock in Claude Code 2.1.359 (January 5, 2027). With that value, prompt hooks and agent hooks stay in the regions of a managed `availableModels` list. The setting looks like this:

```
"availableModelsMatch": "exact"
```